**Q: Someone mentioned building a "mod" for Claude Code. What is that, and how is it different from a normal plugin with hooks?**

A mod is a Claude Code plugin whose `hooks/hooks.json` lists a module file under a `modules` key. That module lets you write hooks as JavaScript functions. These functions run inside Claude Code, and they're able to draw in its interface.

The familiar kind of hook sits under the top-level `"hooks"` key and runs a shell command, an HTTP request, an MCP tool call, a prompt to a model, or a subagent. The `modules` key goes in that same `hooks/hooks.json` file at the plugin root. Having such a module is what makes a plugin a mod.